**Q: We have Claude Platform on AWS, and my machine already gets AWS access through an IAM role. What do I need to set so the `ant` CLI uses that?**

Give `ant` a region and your workspace ID:

```sh
export AWS_REGION=us-east-1
export ANTHROPIC_AWS_WORKSPACE_ID=wrkspc_...
ant models list
```

The flags `--aws-region` and `--aws-workspace-id` supply the same settings. Requests then travel through the Claude Platform on AWS gateway, signed with your AWS credentials. The CLI uses any credentials that the AWS default credential chain finds, which covers your IAM role as well as `AWS_PROFILE` and keys set in the environment. When you don't pass `--aws-region`, the region comes from `AWS_REGION` first and then from `AWS_DEFAULT_REGION`.